Strict tool use, a feature of the Claude API, is for applications that need Claude's tool inputs to follow the tool's schema. The tool input is the `input` object inside a `tool_use` block, and the schema is the tool's `input_schema`. You enable the feature where the tools are declared, by adding `strict: true` to your tool definitions.